A wine-pairing recommender written in Rust is moving to a Google-hosted machine. The default cloud login is already in place there, yet the client that should reach Claude never uses it. The startup code begins with `Client::builder()`.

That constructor is the cause. In the Claude API Rust SDK (in beta), each supported cloud platform has its own client under `anthropic::platforms`, and `Client::builder()` doesn't look for any credentials. Only the platform's `Client::from_env()` and `ClientBuilder::from_env()` find the default AWS or Google credentials, so the program should start from one of those two.

The builder form suits code that sets further options afterward. On Amazon Bedrock, for example, it looks like this:

```rust
let client = anthropic::platforms::bedrock_mantle::ClientBuilder::from_env()
    .region("us-east-1")
    .build()?;
```

The setup for each platform, Google's included, appears in the installed crate at `src/platforms/<module>/mod.rs`.